**I'm building a tool to manage on-demand video channels in Zoom Events, and I'm lost on permissions. What should I be looking at for creating, reading, changing and removing channels?**

Zoom Events groups these endpoints under Video On-Demand (VOD). The granular scopes reference in the Zoom plugin from Anthropic's knowledge-work-plugins repository gives these OAuth scopes:

- Create VOD channel: `zoom_events:write:vod_channel`
- Get VOD channel details: `zoom_events:read:vod_channel`
- List channels: `zoom_events:read:list_all_vod_channels`
- Update VOD channel: `zoom_events:update:vod_channel`
- VOD channel actions: `zoom_events:update:vod_channel`
- Delete VOD Channel: `zoom_events:delete:vod_channel`

Update VOD channel and VOD channel actions share one scope. Each scope is also listed with an `:admin` suffix, for example `zoom_events:read:list_all_vod_channels:admin`.